The "Fast Decision Tree" in the Zoom plugin's Video SDK Web runbook maps three symptoms of a Zoom Video SDK Web app to their causes. A join that fails immediately points to an invalid or expired token, or to a session field mismatch. Stuck media state points to a listener binding/order issue, or to a permission/device problem. Inconsistent behavior after an update points to a wrapper/native SDK version mismatch. The Zoom plugin is a Claude plugin for planning, building and debugging Zoom integrations.